A university department is retiring the AWS role that Claude used from Slack during a research project, and Hana, the admin, wants the link taken out of Claude's setup.

The link is a federated connection in Claude Tag, one where Claude proves its identity with a short-lived signed token. It lives in a bundle and is deleted from there. At `claude.ai/admin-settings/claude-tag`, she follows these steps:

1. Open the connection's bundle from the **Bundles** tab.
2. Under **What's in it**, open the connection's **⋮** menu and choose **Remove credential**.
3. Click **Delete** to confirm.

If she doesn't know the bundle, the **Set by** column of the connector's **Access from** table names it. Claude stops using a removed cloud role within about a minute, but AWS credentials already exchanged last 1 hour, the role session length.